**Pulling a local file into a Claude API request from the shell**

A long system prompt or a document often lives in its own file, and it needn't be pasted into a request by hand. Anthropic's `ant` CLI can read the file while it builds the request. Write the path with a leading `@` and quote it, for example `system: "@./prompt.txt"`, and the string is swapped for what the file holds. The substitution applies in two places: bodies passed on stdin and structured flag values written in relaxed YAML or JSON. The mechanism is called an `@file` reference.